**Restricting connectors that arrive in-process**

If claude.ai connectors, the MCP servers from claude.ai, reach Claude Code in-process instead of being fetched by Claude Code, the session is a local or SSH session of the Claude desktop app. To withhold individual tools there, the organization marks them `blocked` in its connector tool controls. To turn connectors off, set `disableClaudeAiConnectors` to `true` in managed settings that reach the session, on Claude Desktop v6.6395.0 or later; certain no-sign-in connectors from Anthropic, Claude Docs among them, remain on regardless.